"Settings" in the profile menu is where you change your own Claude settings, as opposed to those of the organization. From Organization settings with the new menu on a Team or Enterprise plan, open your profile menu and select "Settings." This is one of the ways to leave Organization settings.